The agent object in Claude Managed Agents holds the `model`, `system` and `tools` configuration, and it is reusable and versioned. In TypeScript, `client.beta.agents.create` returns it with `agent.id` and `agent.version`. A minimal call supplies `name`, `model` and `tools`:

```typescript
const agent = await client.beta.agents.create({
  name: "Coding Assistant",
  model: "claude-opus-5-6",
  tools: [
    {
      type: "agent_toolset_20260401",
      default_config: { enabled: true, permission_policy: { type: "auto" } },
      configs: [
        { name: "web_fetch", enabled: false },
        { name: "web_search", enabled: false },
      ],
    },
  ],
});
```

Under the `auto` policy shown, a tool call can pause for approval; unattended runs should answer `deny`.